"Where is the endpoint for making the agent check its own work?" asks a developer building a wedding seating planner. He wants the agent to rearrange tables until every rule on the couple's list is met, and he has been hunting for a standalone grading service.

What he needs is an outcome, a description of the finished result plus a rubric of gradeable criteria. Outcomes are used through the Managed Agents API, which has beta status and supports them on all models. He sends a `user.define_outcome` event to a Managed Agents session, and a grader is provisioned automatically. Requests need the `managed-agents-2026-04-01` beta header. The verdict comes back through the same API, either as a `span.outcome_evaluation_end` event or by retrieving the session, shown here in the Python SDK:

```python
session = client.beta.sessions.retrieve(session.id)

for outcome in session.outcome_evaluations:
    print(f"{outcome.outcome_id}: {outcome.result}")
```